# Decision Guide: How Eve Legal Picks a Claude Model

Eve Legal, an AI-native platform for plaintiff-side law firms, described its model choices in an Anthropic customer case study. Those choices can be read as four questions.

**1. Do the benchmarks give Eve confidence?** Candidates are evaluated on PlaintiffBench, Eve's proprietary benchmark of around 420 test suites, run against every model the company uses. Co-founder and Chief Product Officer Matt Noe set the bar this way: "We are only willing to move forward on a model when we have confidence in those benchmarks."

**2. How hard is the task?** At the time of the case study, Claude Opus 4.8 was the production default for the platform's most complex work. The hardest scenarios and long, multi-turn tasks went to Claude Opus. Lighter extraction work went to Claude Sonnet, for which the case study gives no version number.

**3. Does the work depend on dates and long records?** Injury cases hinge on timelines, so a model has to reason precisely about when treatments happened and in what order. Noe named this temporal reasoning as Claude's standout. He added: "Faithfulness and grounding on long documents is another dimension where we measure models, and Claude always stands at the top."

**4. Must the output sound like the firm?** Law firms hand Eve their document templates, and Eve's drafts have to read as though the firm wrote them. "We found Claude models, in particular Opus, really give us the style adherence of the law firm," Noe said. "It's very personalized to the lawyer's style of writing."

The judgments in questions 3 and 4 are Noe's, given while Claude Opus 4.8 was Eve's default for complex work.